**Which version are we on? Ask that before debugging**

Sessions have begun to stall for a veterinary clinic's appointment-scheduling agent, which runs on the clinic group's own servers. The developer's instinct is to open configuration files and start changing values one at a time.

For self-hosted Claude Managed Agents, troubleshooting begins somewhere else: confirm that the deployment runs the latest release. That check comes ahead of any work on specific symptoms such as stalled sessions or missing tools.

One exception applies. If you are partway through an upgrade or a rollback, this first step doesn't apply, and you work on the failure in front of you. The clinic's developer has no upgrade or rollback in progress, so they check the running release, move to the latest one if it is behind, and only then investigate the stalled sessions.